**Which key goes with which call: a credential map for self-hosted Managed Agents**

Two credentials matter when operating a self-hosted Claude Managed Agents environment on the Claude API: the organization API key and the environment key. They aren't interchangeable everywhere.

| Call | Accepts | Use |
| --- | --- | --- |
| Queue statistics | Either key | Organization API key, from outside the worker host |
| Stop a work item | Either key | Organization API key, from outside the worker host |
| List Work Items | Environment key; rejects the organization API key | `Authorization: Bearer $ANTHROPIC_ENVIRONMENT_KEY` |

The third row surprises people who build tooling around a single key. List Work Items is how you find a work item's ID, so a tool that looks up an item and then stops it with the organization key handles both credentials.

Location matters because of what runs on the worker host. If `ANTHROPIC_API_KEY` is set there, agent tool calls are exposed to a credential that is scoped to the whole organization. A Python check like this one therefore belongs on a monitoring machine:

```python
import os

import anthropic

client = anthropic.Anthropic()

stats = client.beta.environments.work.stats(os.environ["ANTHROPIC_ENVIRONMENT_ID"])
print(f"depth={stats.depth} pending={stats.pending}")
```

It prints the number of items waiting to be claimed and the number claimed but unacknowledged.

These operations are in beta under the header `managed-agents-2026-04-01`. Besides the Claude API, they're offered on Claude Platform on AWS and on Claude Models on Google Cloud (Anthropic managed), where you write your own worker that calls the Environments Work endpoints. On a cloud platform, different credentials take the place of both keys in the table.